**A colleague told me the template in the anthropics/healthcare clinical-trial-protocol skill requires screening within 28 days of enrollment. Is that a fixed rule?**

No. Section 8.2, Safety and Other Assessments, asks the writer to state the time frame before enrollment within which screening procedures and evaluations must be performed, and "within 28 days prior to enrollment" appears only as its example. The same passage asks for the sequence of events during screening and any decision points about participant eligibility. When a separate screening protocol is developed, the writer describes how it will be used to identify participants for the study. Section 8.2 also calls for any special conditions that must be achieved during enrollment and/or initial administration of the study intervention.